**How do I prove a stream idle timeout is behind our long-thinking failures?**

*Before I change any policy on our Claude apps gateway, I'd like evidence that Claude Code is ending idle streams. Where do I look?*

Ask a developer to reproduce the failure while Claude Code writes a debug file:

```bash
claude --debug-file ./claude-debug.txt
```

Next, search `claude-debug.txt` for this line:

```text
Error streaming, falling back to non-streaming mode: Stream idle timeout - no chunks received
```

Finding it confirms the cause, and the remedy is raising `CLAUDE_STREAM_IDLE_TIMEOUT_MS` in a gateway policy. One exception: when developers have `CLAUDE_CODE_DISABLE_NONSTREAMING_FALLBACK` set to `1`, there are no requests without streaming, and the turn ends with `API Error: Stream idle timeout - no chunks received` instead.